**Briefing for Developers Scoring Outputs with the k12-teacher-skills Rubrics**

**Structure.** The rubrics in the `evals` directory of Anthropic's k12-teacher-skills repository are CSV files whose `Bucket` field holds one of four values: `P` (Pedagogy), `R` (Rigor), `O` (Output/Formatting) or `M` (Model Scaffolding). Together they form the P/R/O/M framework, and no criterion falls outside it.

**The M bucket needs different evidence.** Model Scaffolding criteria concern the model's conversational behavior instead of the content of the artifact. They ask whether the model requested missing information before generating, whether it produced student-facing materials on its own initiative with no re-prompting, and whether it closed Turn 1 with meaningful follow-up options. The suggested LLM-as-judge system prompt handles this with a grading rule:

```
  - Judge criteria in the `M` (Model Scaffolding) bucket against the chat
    response. Judge all other criteria against the attached documents — the
    content must actually be present in the documents, not merely claimed in
    the chat response.
```

**Subject matters.** Because the rubrics reflect discipline-specific instructional models, they branch by subject. Full standards coverage and student discourse are measured in math. Inquiry, writing and quantitative reasoning are required in science, while sourcing and argumentation are the focus in social studies.

**Data dependency.** The skills rely on the Knowledge Graph (KG) from Learning Commons, a curated, structured dataset of academic standards, learning progressions, misconceptions and high-quality instructional materials. Some criteria refer to specific content drawn from it, for example standard progressions, IM misconceptions and learning components. Scoring those criteria accurately against real model outputs requires KG access. The evals README directs readers to https://learningcommons.org to get set up with the Learning Commons MCP.